A fishing-charter booking site gets Claude through Amazon Bedrock. Its developer wants an agent that plans trips over several exchanges, and she is about to paste in a standard session-creation sample. Claude Managed Agents sessions, which are agent instances that keep conversation history, are supported on Amazon Bedrock, along with three other platforms: the Claude API, Claude Platform on AWS and Claude Models on Google Cloud (Anthropic managed). The status is beta on all four, and the beta header is `managed-agents-2026-04-01`.

Bedrock needs extra care. Most of the standard session samples require changes there, and some parts of the general session guidance don't apply at all. She should read the dedicated Claude Managed Agents for Amazon Bedrock guide first and adapt her code from it. Claude Platform on AWS is listed as a separate platform from Amazon Bedrock.